`client.Beta.Organization.Academy.Enrollments.List` is a beta method in the Anthropic Go SDK that lists an organization's Academy enrollments. It takes a context and an `anthropic.BetaOrganizationAcademyEnrollmentListParams` value, sends GET /v1/organizations/academy/enrollments, and returns `*pagination.PageCursor[anthropic.BetaAcademyEnrollment]` together with an error. `Enrollments` offers no other method. Here `client` is the SDK client and `ctx` is a `context.Context`:

```go
var params anthropic.BetaOrganizationAcademyEnrollmentListParams
page, err := client.Beta.Organization.Academy.Enrollments.List(ctx, params)
```